An auction house generates lot descriptions through the Claude API, and its developer has been piling speed ideas into one uncommitted heap: static instructions moved first for prompt caching, a shorter output format and lower effort. Descriptions arrive sooner, but nobody can say which edit did it or which is safe to keep.

Latency changes belong in one diff apiece, so each effect can be told apart and each edit reverted alone. Every diff carries one of three tags:

- *measured*: timed, and also checked on the eval, the project's test of answer quality.
- *proposed*: suggested, with no measurement yet.
- *quality not checked*: timed at most.

If the shorter format has a stopwatch number but no eval run, its tag is *quality not checked*. A diff is committed only when the project's owner says so.